For a prototype on Amazon Bedrock's `bedrock-mantle` endpoint, a team may want a Claude model that every Bedrock customer is allowed to use. Two Opus versions qualify, `anthropic.claude-opus-4-8` (Claude Opus 4.8) and `anthropic.claude-opus-4-7` (Claude Opus 4.7), as do two Fable versions, `anthropic.claude-fable-5-1` (Claude Fable 5.1) and `anthropic.claude-fable-5` (Claude Fable 5). `anthropic.claude-sonnet-5` (Claude Sonnet 5) and `anthropic.claude-haiku-4-5` (Claude Haiku 4.5) complete the group. The AWS account still needs Amazon Bedrock model access enabled for the chosen model. These six carry the access status Open in Claude in Amazon Bedrock.